**Finding your earlier decks and designs under Artifacts**

To see designs and decks from an old third-party configuration in Claude Desktop on third-party (3P), look under **Artifacts**. They appear there only if Design and Slides is turned on by your administrator and the app is on version 7.37095.0 or later. The automatic copy of earlier third-party sessions delivers them. If that copy happened on an older version, the first launch of 7.37095.0 or later adds them, but only while the automatic copy remains enabled.